**Having Claude look at an image**

An application sometimes holds information as a picture instead of text, for example an image of an invoice. The developer can send that image to Claude, which is able to read it and analyze what it shows. On Claude Platform, the feature covering images sent to Claude for reading and analysis is called vision.